**Landing on the wrong deletion article**

Amara, a freelance travel writer on Claude Max, wants to clear away old brainstorming chats. A web search takes her to an Anthropic Privacy Center article titled "Can you delete data that I sent via API?", where she reads that ad hoc deletion is not supported. She concludes that the statement is about her account.

It is not about her plan. That article covers commercial products such as Claude for Work and the Anthropic API, and its statement on ad hoc deletion (one-off removal on request) concerns paid API customers. Consumer products have separate guidance: these are Claude Free, Pro and Max, plus Claude Code when it is used from accounts on those plans. The opening lines of the API article link to that consumer guidance, and Amara should follow the link to find what applies to Claude Max.